"CSV has a numeric `price` column" names something that can be checked, while "data looks good" only describes an impression. In Claude Managed Agents (beta), the first style is correct for an outcome (a graded task) and the second produces noisy loops, since the grader scores every criterion independently. This Python SDK call uses the explicit style:

```python
client.beta.sessions.events.send(
    session_id=session.id,
    events=[
        {
            "type": "user.define_outcome",
            "description": "Build a product price list as a CSV",
            "rubric": {"type": "text", "content": "- CSV has a numeric `price` column"},
        }
    ],
)
```

Such criteria belong in the `rubric` field.